**Q: Our team runs cloud sessions at claude.ai/code and uses Claude Code projects. When our MCP server asks for input, who gets the prompt?**

The owner does, if they're looking at it. On Model Context Protocol (MCP) specification version 2026-07-28, Claude Code on the web shows elicitation requests (forms and links) to the person who owns the cloud session and has it open. In Claude Code projects, on the web and in the Claude desktop app, requests go to the person who owns the project and has the thread open, provided the thread runs on infrastructure that Anthropic manages. The Claude Code on the web limits apply to those threads too: keep to 64 fields and 256 options in a choice, and plan for 60 seconds from the start of the tool call.